**Q: Requests-per-minute usage on our fallback model is higher than the number of refusals we hand to it. Could fast mode be doubling something?**

A: It can. With server-side fallback on the Claude API, an attempt that is refused at fast speed and then runs at standard speed counts twice against that model's requests-per-minute limit. You see one attempt, and the limit records two requests.

For example, 40 attempts in a minute that each take this path use 80 requests of the limit. Include that case when you size headroom on the fallback model for fast mode traffic. If you name your fallback models and set `speed: "standard"` on their entries, those attempts run at standard speed to begin with.